**`/readyz` check after changing the Agent Proxy secrets file**

`/readyz` is the endpoint that shows whether Claude Code's self-hosted Agent Proxy started: it should answer 200. Check it right after restarting the proxy with a secrets file, and in Kubernetes wait for the rollout first. The check matters because the proxy doesn't start if the secrets file doesn't parse, and a long outage can end running runners. When the proxy fails to start, look for a `secret config:` line in its log, fix the file, and restart the proxy.